**Looking up one service account by its ID**

A developer who holds the `svac_...` ID of a service account and wants that account's record sends a GET request with the ID as the last path segment:

```
GET /v1/organizations/service_accounts/{service_account_id}
```

One service account comes back, meaning one of the organization's named non-human identities. Authentication has to use an `org:admin`-scoped OAuth access token, because Admin API keys are refused here. In the Claude API, this beta operation is called Get Service Account.